A used car search agent has a strict list of dealer sites, and a small admin service runs on the same machine as its browser. The infrastructure engineer believes that the list plus a firewall outside the container keeps that service unreachable.

It doesn't. With the browser toolset in the Python and TypeScript SDKs (in beta), the URL policy checks only the URL in a `navigate` call. A link that Claude clicks, or a redirect, can still take the browser to loopback (`localhost`, `127.0.0.1`), to link-local addresses such as the cloud metadata address `169.254.169.254`, and to private network ranges.

Egress rules on the container can block the link-local and private addresses. Rules enforced outside the container can't block loopback, so the outside firewall leaves the admin service exposed. One of the recommended safety steps is to isolate the browser host in a dedicated container or VM for each session.